**Tax-season-organizer with a docx, md, notion or canva preference**

The tax-season-organizer skill in Anthropic's small-business plugin supports four alternatives to its default HTML page, the visual artifact. For a docx or md preference, Claude delivers the same content as a DOCX or markdown file. For notion, it creates a Notion page via the connector in a named destination and never overwrites. For canva, it creates a Canva Doc via the Canva connector, making a new design each run, naming it with the date and turning tables into lists. If Notion or Canva is not connected, Claude falls back to the visual artifact and says that is why.